After a week of experiments, a solo app developer named Leo has an old trial job that he no longer needs. He had used it to send Claude a group of test prompts, and now he wants it removed.

That job is a Message Batch, a set of Message creation requests sent together through the Claude API. The endpoint named Delete a Message Batch deletes one:

```
DELETE /v1/messages/batches/{message_batch_id}
```

Leo substitutes the ID of his trial batch for `{message_batch_id}`. The path is identical to the one for Retrieve a Message Batch, so the HTTP method decides what happens: `GET` retrieves the batch, while `DELETE` deletes it. Canceling is a separate operation with its own endpoint, `POST /v1/messages/batches/{message_batch_id}/cancel`.